A developer building a recipe-suggestion app wants to try Claude from the terminal before writing any backend code, but keeps guessing at the word order of commands. The `ant` CLI, the command-line tool for the Claude API, uses one consistent shape: the resource comes first, then the action, then any flags. When a resource is nested inside another, a colon joins the names.

```text
ant <resource>[:<subresource>] <action> [flags]
```

Listing models and sending a message both fit that pattern:

```bash
ant models list
ant messages create --model claude-opus-5-6 --max-tokens 1024 ...
```

Guessing isn't necessary. Running `ant --help` prints every resource the CLI knows about, and adding `--help` to a subcommand, as in `ant messages create --help`, shows the flags that the subcommand accepts.